**I heard that generative AI use among in-house legal teams roughly doubled in a single year. Is that true?**

That is close to what one survey reported. The 2026 FTI Consulting / Relativity General Counsel Report found that 87% of general counsel reported generative AI use within their teams. The figure the prior year was 44%, so it nearly doubled, and in 2023 it was just 20%. These percentages reflect what general counsel said about their own teams. Anthropic cited the report at the opening of its May 15, 2026 article, "Deploying Claude across the legal industry," as context for how quickly legal departments were adopting the technology.